**Q: Which Google numbers can Windsor.ai for Local Business report?**

The Windsor.ai for Local Business plugin for Claude reports on Google Business Profile activity for each location. It covers views on Search and on Maps, and the actions people take: calls, direction requests, website clicks and bookings. It also shows the search keywords that find each location, so an agency with several branches can see which terms lead to which one. On the reputation side, the plugin reports reviews, ratings and reply rates. All of this is read from Claude through Windsor.ai.